Priya leads the platform team at a logistics startup whose Claude API organization runs under zero data retention (ZDR). One research project needs 30 days of retention, but she doesn't want to change how the rest of the company's traffic is handled, and she has been considering opening a second organization just for that project.

A second organization isn't necessary. In the Claude Console, a ZDR organization can turn on 30-day data retention for one Workspace at a time, so Priya can enable it for the research Workspace alone from the **Data retention** page (platform.claude.com/settings/privacy). The setting exists only for organizations on the Claude API that use zero data retention. A friend of hers at a company that already retains data for 30 days looked for the same option and found nothing, because such organizations don't have this setting.